A chart, graph, or dashboard built in Claude Code raises several design questions: which form fits the data, what role each color plays, and whether the palette has enough contrast and is safe for colorblind readers. One bundled skill handles these choices, checks the palette with a bundled script, and adds rules for marks, interaction, and accessibility. You run it as `/dataviz`, optionally followed by a request. Expect brand-neutral placeholder colors, and swap in your own palette afterward.